**InputExamples won't accept my JSON string**

Go, Claude API. I passed `"{\"order_id\": \"A-1001\"}"` as an example input for my order tool and the compiler complains. What shape does it want?

**Answer:** In the Anthropic Go SDK, `ToolParam.InputExamples` is typed `[]map[string]any`. It holds example inputs for the tool, one map per example, so write Go maps instead of serialized JSON. For a tool whose input schema has a string property `order_id`, a single example is `[]map[string]any{{"order_id": "A-1001"}}`. The field sits directly on the non-beta `ToolParam` and needs no beta header.

```go
{OfTool: &anthropic.ToolParam{
    Name:          "lookup_order",
    InputSchema:   anthropic.ToolInputSchemaParam{Properties: map[string]any{"order_id": map[string]any{"type": "string"}}, Required: []string{"order_id"}},
    InputExamples: []map[string]any{{"order_id": "A-1001"}},
}},
```